**Supplying skills without a Skills API on Amazon Bedrock**

A developer moving an agent to the Claude Managed Agents beta on Amazon Bedrock will find two things missing: prebuilt skills and the Skills API. What the agent uses in their place is a folder. One location for it is the sandbox that runs the agent's tools. The second location is Amazon S3, an option tied to sessions that use AgentCore Runtime, the service that runs built-in tools in your AWS account. Folders in those two places are the form skills take on Amazon Bedrock.